Event payloads in SEP-3415, the Model Context Protocol (MCP) Events extension created 2026-10-05, are untrusted data. To counter prompt injection, clients sanitize or sandbox them before they reach the LLM, as they do with tool results. Servers contribute through payload minimality: they deliver only triage fields such as sender, subject and ID, and the client fetches full content through tools on demand. Small payloads shrink the injection surface and limit exposure of PII in event infrastructure such as logs, queues and buffers.